`sandbox_egress_restricted` is an error code that the beta Create Federation Rule endpoint of the Claude API can return, and it comes with HTTP status 403. That endpoint, `POST /v1/organizations/federation_rules`, creates a rule that binds an external OIDC identity to a service account in your organization. The code is the value of `error.details.error_code` in the response body, so a client reads it from the JSON. The general HTTP errors that any Claude API method can return remain possible on the same call.